# Six mistakes when giving an S3 safeguards bucket a new KMS key

Teams that created their IAM roles with their own tooling can move an Amazon S3 bucket used as customer-owned storage for Enterprise Frontier Safeguards (beta) to another KMS key. These are the slips to watch for.

1. **Changing only the AWS side.** The procedure opens with deleting the External Storage, the bucket's registration with Anthropic. It closes with registering the bucket again and activating it. Role access, the key policy and default encryption are changed between those two ends.
2. **Getting the set of roles wrong.** Each role must be allowed to use the new key, with `media-erasure` as the single exception.
3. **Missing the write conditions.** The `transcripts` and `review` roles have write conditions that name the key, and the update has to reach those too.
4. **Forgetting S3 Inventory.** Its daily reports can be delivered only if the new key's policy lets Amazon S3 call `kms:GenerateDataKey`. The key policy in your setup file shows this permission.
5. **Naming the key some other way, or picking any available key.** Set the bucket's default encryption using the key ARN. The key also has to satisfy the same requirements that apply to the bucket's key when you create the bucket and its KMS key with your own tooling.
6. **Re-registering a bucket whose roles have fixed names.** A setup with role names like `anthropic-efs-ingest` shouldn't register the same bucket again. It needs a new bucket, created with the setup file from Anthropic.